Two Python client objects sit side by side in a dog-grooming scheduler: one hard-wired to an address for chat messages, the other to an address for organization-level calls. Both talk to Claude Models on Google Cloud (Anthropic managed), and the maintainer would like just one.

The latest version of the `AnthropicGoogleCloud` SDK client, which is in beta, makes that choice for each request. It uses either the base URL containing `workspaces/{workspace}` or the one containing `claudeOrganization`. This holds only when you haven't set the base URL yourself, which `ANTHROPIC_GOOGLE_CLOUD_BASE_URL` does (or `--google-cloud-base-url` in the `ant` CLI). Left unset, the base URL is derived from the project, location and workspace ID.

The maintainer updates the package, drops both fixed addresses, and supplies only these:

```bash
pip install -U "anthropic[google_cloud]"
export ANTHROPIC_GOOGLE_CLOUD_PROJECT="my-project-id"
export ANTHROPIC_GOOGLE_CLOUD_WORKSPACE_ID="wrkspc_01AbCdEf23GhIj"
```